**Request headers for the Artifact content download**

*Question:* Headers for downloading Artifact content on the Compliance API: which ones does it take, and is `x-api-key` mandatory?

*Answer:* The Download Code Artifact Content endpoint, `GET /v1/compliance/apps/code/artifacts/{artifact_id}/content`, defines two request headers, both strings. One is `anthropic-version`. The other is `x-api-key`, and it is optional, so a request doesn't have to include it. This call sets the version and supplies the Compliance API key in an `Authorization` header, with no `x-api-key`:

```bash
curl https://api.anthropic.com/v1/compliance/apps/code/artifacts/$ARTIFACT_ID/content \
    -H 'anthropic-version: 2026-10-21' \
    -H "Authorization: Bearer $ANTHROPIC_COMPLIANCE_API_KEY"
```

When the key cannot read the Artifact, the endpoint returns `404`, the same status it gives for an Artifact that doesn't exist.